# Launch checklist: verify the Claude model ID for each deployment target

Run through these checks before releasing a service that calls Claude, taking the items that match the platforms in use.

- [ ] **Claude API with a Claude 4.5 model: the ID includes its date.** Send `claude-haiku-4-5-20251001` when the model must stay constant. The short form `claude-haiku-4-5` is a convenience alias that points to the most recent dated snapshot for that minor version. The promise that the underlying model remains the same for an ID's lifetime covers model IDs and leaves aliases out.

- [ ] **Amazon Bedrock `bedrock-runtime`: the ID carries an inference profile prefix.** An inference profile ID is the base model ID with a prefix such as `global.` or `us.`, for example `global.anthropic.claude-opus-5-5`. Models of the Claude 4.6 generation and later need it, and so do older models with dated IDs. Confirm which prefixes the chosen model has, since they are listed per model.

- [ ] **Claude Models on Google Cloud (Anthropic managed): the ID has the Claude API format.** No rewriting is needed for either generation. A dated ID keeps its hyphen, as in `claude-haiku-4-5-20251001`, and a dateless ID such as `claude-sonnet-4-6` keeps its shape.

- [ ] **Microsoft Foundry, Claude Platform on AWS or Amazon Bedrock `bedrock-mantle` with a pre-4.6 model: the ID comes from that platform's model table.** These three list such models by an ID that has no date.

- [ ] **Both Bedrock endpoints in one codebase: the IDs are stored separately.** For models older than the 4.6 generation, `bedrock-runtime` IDs contain the date, as in `anthropic.claude-haiku-4-5-20251001-v1:0`, while `bedrock-mantle` IDs do not.